A newly hired plant manager wants a quick summary of how the plant was configured: which sites, which connections and which templates are still missing. In Claude for Manufacturing, that summary is the `## Plant context` block. Its template shows profile version 2 and has fourteen fields: Profile version, Configured, Company, Sites, Connectors live, Connectors not live, Export folder, Export refresh, Standards certified to, Templates on file, Templates missing, Report depth, Rates and Gaps open. Part of the template's example reads:

```markdown
## Plant context

- **Profile version:** 2
- **Company:** Example Manufacturing
- **Sites:** Fairview (default) - Brantford
- **Templates missing:** quote layout, supplier RFQ package, trade study memo
- **Gaps open:** 4
```

The Rates field points to Commercial rates and holds no amounts. Skills read these headings and field names as written, so they cannot be edited per plant.